Classic project figures in the Claude Enterprise Analytics API cover projects that bundle chats and exclude usage in the new projects experience, so they can decline as users adopt it. An upgrade archives the classic project, leaves its chats there, and creates a new project with its own `chan_` ID. That project can then appear on both `/v1/organizations/analytics/apps/chat/projects` and `/v1/organizations/analytics/projects` under two IDs, and no field connects them.